# Pull request comments: a summarizer fed by an MCP server

This change uses the Anthropic TypeScript SDK. `mcpClient` is a connected Model Context Protocol (MCP) client, `anthropic` is the SDK client, and `toClaudeMessages` and `toClaudeBlock` are converters that the author wrote.

```typescript
const { messages } = await mcpClient.getPrompt({ name: "my-prompt" });
await anthropic.beta.messages.create({
  model: "claude-opus-5-6",
  max_tokens: 1024,
  messages: toClaudeMessages(messages)
});

const resource = await mcpClient.readResource({ uri: "file:///path/to/doc.txt" });
const block = toClaudeBlock(resource);
```

**Comment 1: delete both converters.** The beta module `@anthropic-ai/sdk/helpers/beta/mcp` exports `mcpMessages`, `mcpResourceToContent`, `mcpResourceToFile` and `mcpTools`, which turn MCP prompts, resources and tools into Claude API types.

**Comment 2: the prompt call.** Keep `getPrompt()` and `anthropic.beta.messages.create()`, and write `messages: mcpMessages(messages)`.

**Comment 3: the resource.** Convert it inside the message's `content` array, next to the instruction:

```typescript
await anthropic.beta.messages.create({
  model: "claude-opus-5-6",
  max_tokens: 1024,
  messages: [
    {
      role: "user",
      content: [
        mcpResourceToContent(resource),
        { type: "text", text: "Summarize this document" }
      ]
    }
  ]
});
```

**Comment 4: plan for a throw.** When a value has no support in the Claude API, for instance a resource link or an unsupported MIME type, both `mcpMessages()` and `mcpResourceToContent()` raise `UnsupportedMCPValueError`. Add handling around each call.

**Comment 5: resources of other types.** `mcpResourceToFile()` takes any MIME type. Where a resource should become an uploaded file and not message content, use this:

```typescript
const fileResource = await mcpClient.readResource({ uri: "file:///path/to/data.json" });
await anthropic.files.upload({ file: mcpResourceToFile(fileResource) });
```